To extend the Claude Code mods API with a method of your own, such as `$.greeter.hello`, return an object that contains the new namespace alongside the API you received. The JavaScript hook below takes the value from `next(e)` and places a `greeter` namespace next to it:

```javascript
on('engine.create', async ($, e, next) => {
  const api = await next(e)
  return { ...api, greeter: { hello: async ({ name }) => 'Hello, ' + name } }
})
```

The event that accepts this return value is `engine.create`, and the hook belongs inside the mod's `register` function.